Support call recordings can feed operational analytics instead of stopping at raw transcript text. To get there, recordings are pulled from storage or exported meeting assets and transcribed, and the text is saved along with speaker and timing metadata. Sentiment, keyword, escalation or QA logic comes afterwards, in services the developer owns, because the transcription step is meant to do transcription only. The partner-built Zoom plugin for Claude describes this design in its `scribe` skill as the "Customer Support Voice-to-Insights Pipeline."